Hundreds of company tools, available to one agent at the same time: that was the result of teaching an agent to operate products previously offered as standalone software. With that setup, the big test for Claude became how well it makes plans and uses the tools effectively and correctly, CTO Joel Hron said in an Anthropic article dated July 8, 2026. The company that built the agent and applies the test is Thomson Reuters.